**Q: I'm a new product owner and Claude just handed me a spec.md. What am I supposed to check, going by Anthropic's AI-native SDLC playbook?**

A: Review spec.md, the requirements and design spec, against the original idea in intent.md. Ask whether the spec solves the stated problem and whether the open questions from intent.md are answered or carried forward. Work through the concerns that Claude flagged first, because they are the points an analyst would have escalated, and resolve each one with its policy owner before engineering sees the spec. Then commit spec.md alongside intent.md, so the pair records what was asked for and what was decided.